**How an unrelated Okta app could get an Anthropic token**

Suppose that several teams can register service apps on the same Okta authorization server. Tokens for all those apps carry an identical issuer, so the issuer alone cannot tell one app from another. Under Workload Identity Federation, a new app from any of those teams could exchange its Okta token for a Claude API access token if the federation rule accepts every service app on the server. A rule behaves that way when it omits `subject_prefix`.